**A group in our Claude Enterprise org has an entry in `role_ids` that means nothing to me. How do I turn that ID into something readable with the Python SDK?**

Retrieve the role. The Admin API endpoint `GET /v1/organizations/rbac_roles/{rbac_role_id}` returns a single custom role by its ID, and the `display_name` field holds the name:

```python
client = anthropic.Anthropic()

role = client.beta.organization.rbac_roles.retrieve("rbac_role_01CdEfGhIjKlMnOpQrStUv")

print(f"id: {role.id}")
print(f"display_name: {role.display_name}")
```

Check your key before you run it. Reading groups takes `read:rbac_groups`, but this call requires `read:members` on your Enterprise Admin API key. If Anthropic provisioned the role, the name that you get back can differ from the label shown in claude.ai.